A multi-region or regional endpoint for Claude on Google Cloud points to Claude Models on Google Cloud (Google managed), which also provides a global endpoint. The other way of reaching Claude from a Google Cloud project uses the location value `global`. That one is Claude Models on Google Cloud (Anthropic managed), the offering operated by Anthropic.